Retrying a failed first install of the self-hosted Claude Managed Agents server on Kubernetes starts with `helm uninstall` for that release. Then run the install again:

```bash
helm install cma-server kubernetes/server/chart --namespace cma-server -f cma-server-values.yaml --wait
```

This creates the environment `default`. To see that its key was stored, run `kubectl -n cma-server logs job/cma-server-environment-default` and look for a line starting `filled Secret cma/cma-environment`, which names the namespace `cma` and the Secret `cma-environment`.